**I assumed a Claude Code trace only holds Claude Code's own spans. Can my MCP server or build script show up in it too?**

They can. While its beta distributed tracing is active, Claude Code can hand W3C trace context, the standard way of identifying a trace across services, to what it calls. The receiving service or command can then add its own spans to Claude Code's trace.

Three kinds of calls are covered. Model requests and MCP requests over `http` or `sse` get a `traceparent` header, and local commands get a `TRACEPARENT` environment variable. Defaults depend on your setup: MCP requests and local commands receive context only when `ANTHROPIC_BASE_URL` is unset or points at the Anthropic API, and some cloud providers need `CLAUDE_CODE_PROPAGATE_TRACEPARENT=1` for model requests.